**My Claude Managed Agents outcome just says "fixes the reported bug". How does the agent get the actual bug report if I'm not meant to send a message alongside an outcome?**

This is the one exception to that rule. Ordinarily, in Managed Agents (beta), a `user.define_outcome` event (a task description plus a grading rubric) starts the work alone, with no `user.message`. An outcome worded as generally as yours needs the bug report itself, though. Put both events in one `initial_events` array, the list of events that seeds a session at creation. Order matters: the `user.message` holding the bug report goes first, and the `user.define_outcome` goes second.